`/commit`, the slash command in Anthropic's Commit Commands Plugin for Claude Code that generates a message and creates a git commit, comes with best practices in the plugin's README. The README says to use it for routine commits during development, to review the staged changes before committing, and to let Claude analyze the changes and match the repository's commit style. It also advises trusting the automated message while verifying that it is accurate.